A session-level `user.interrupt` in Claude Managed Agents (beta), meaning one sent without a `session_thread_id`, halts the whole session even while an advisor consultation is in progress. Every thread stops, including the primary thread. The advisor thread, where the advisor model was preparing mid-turn guidance for the primary thread, is terminated, and no advice is delivered.